**AI Governance Legal: Scope and Assessment Skills**

AI Governance Legal is a plugin in the Claude marketplace. Its listing describes four jobs. The plugin triages proposed AI use cases against the user's registry, runs impact assessments across the regimes in scope, reviews vendor AI terms for training-on-data and liability gaps, and keeps the user's AI policy current with practice.

The plugin includes six skills: ai-inventory, aia-generation, cold-start-interview, customize, matter-workspace and policy-monitor. Two of them, ai-inventory and aia-generation, deal directly with regulatory classification.

The ai-inventory skill is a per-system inventory for the EU AI Act. For each AI system it tracks two attributes. One is the role, which may be provider, deployer, importer, distributor, authorized representative or product manufacturer. The other is the risk tier, and the tiers include prohibited, high-risk and limited.

The aia-generation skill runs an AI impact assessment, abbreviated AIA. An assessment has five parts:

1. Structured intake
2. Risk analysis
3. Regulatory classification per regime in scope
4. A policy consistency diff
5. A recommendation with conditions

These two skills differ in their legal frame and in what they produce. The inventory is tied to one law, the EU AI Act, and records a role and a tier system by system. The assessment classifies against each regime in scope and ends in a recommendation that carries conditions.